The dashboard at a language school says forty people signed up for trial lessons last week, yet the front desk recorded about twenty. Hana, the school's manager, suspects the website is counting something twice or counting the wrong thing.

The `ga4-key-events-check` skill addresses this kind of doubt. It belongs to Google Analytics Skills by PaidSync.ai, a plugin in the Claude marketplace for Google Analytics 4 (GA4). Its purpose, as listed, is to check that GA4 key events, the events marked in a property as results, count real results.

The skill looks at which events are key events and whether each one fires. It also examines double counting, the counting method, and events firing on page load. Those last checks bear directly on Hana's mismatch. She can run the skill from her GA4 exports or live through the plugin's bundled PaidSync connector.